**I'm new to this. My app answers questions from our product manuals using Claude. How can the people using it tell whether an answer really matches the manual?**

Turn on citations. With citations on, your users can check Claude's answers against the documents that your application supplied. In your case, someone who asks a question about a product can compare Claude's reply with the manuals your app sent, instead of accepting the reply on trust. The condition matters: this benefit comes when citations are turned on.

Citations are one of the outcomes of the Claude Academy course on giving Claude the right context, whose lessons use the Messages API and Python code. Keep in mind that the manuals go into Claude's context window, where a long PDF takes up many tokens.